A student studying how plugin commands are written wonders how Claude is supposed to know the structure of rule files before it summarizes them. Is the format explained inside the command, or learned from somewhere else?

In the hookify plugin from Anthropic's claude-plugins-official repository, the `/hookify:list` command handles this with its first instruction, placed above its numbered steps:

```
**Load hookify:writing-rules skill first** to understand rule format.
```

Claude is told to load the `hookify:writing-rules` skill before doing anything else, and the stated reason is to understand the rule format. Only then does it search for rule files, read them and list them. Skill is one of the three tools that the command's frontmatter allows, alongside Glob and Read.